**An identity check under review does not always read `pending`**

Suppose an end user submits an identity check to clear an open restriction and Anthropic is still reviewing it. That end user's profile in the Claude API (beta `BetaUserProfile`) normally shows `pending`, with two exceptions. An open `ban` action ranks first and gives `banned`. An open action whose `reason` is `account_compromise` blocks `pending`, so evaluation falls to `restricted`, the value for any open action. With nothing open, the result is `unrestricted`. The field that applies these rules in order is `enforcement_status`, which `user-profiles-2026-09-04` and earlier beta headers leave out.